# Test Plan: A Python Client for the Claude Compliance API

These helpers parse Compliance API responses, and the cases below pin down behavior that is easy to get wrong.

```python
KNOWN = {"claude_enterprise", "claude_team", "claude_platform"}

def org_kind(org):
    kind = org["organization_type"]
    return kind if kind in KNOWN else None

def next_params(body):
    return {"page": body["next_page"]} if body["has_more"] else None

def local_sessions_for(sessions, user_id):
    return [s for s in sessions if s["user"]["id"] == user_id]
```

**Case 1: organization kinds.** On List organizations records, `claude_enterprise` and `claude_team` mean claude.ai organizations on the Enterprise and Team plans, and `claude_platform` means a Claude Console organization. Other kinds, such as a claude.ai organization on another plan, arrive as `null`. Feed `org_kind` a made-up string and expect `None`, because Anthropic can add values and unknown ones should be handled like `null`.

**Case 2: paging.** Directory endpoints use a token. With `has_more` true, `next_params` must return `next_page` unchanged as the `page` query parameter. The helper must not be reused for the Activity Feed, which pages with `before_id` and `after_id` cursors.

**Case 3: organization filter input.** The `organization_ids[]` filter on the Activity Feed, chat and message retrieval, and the remote session list takes a bare `uuid` or an `org_`-prefixed ID. Validation should allow both. The bare `uuid` is canonical in this API, although most other Anthropic APIs use the prefixed form.

**Case 4: local sessions.** The remote session list supports `organization_ids[]` and `user_ids[]`, but the local session list offers neither filter. Confirm that `local_sessions_for` attributes each session by its `user.id`.